Analysts at a shipping insurer complained that their sign-in ran out without warning in the middle of long tasks. Their administrator, Wei, had resorted to a recurring calendar alert telling everyone to sign in again after lunch.

The company runs Claude Desktop as a third-party (3P) deployment, and the app has a setting for this. Claude Desktop v1.14271.0, released on 2026-06-18, added the `inferenceSessionLifetimeSec` managed configuration key, one of the settings that administrators provision for the app. Wei looks up the session lifetime that the company's identity provider (the service that handles staff sign-in) enforces and sets `inferenceSessionLifetimeSec` to that lifetime. Claude Desktop then shows users a re-authenticate reminder before their sign-in expires, which replaces the calendar alert with a prompt based on the provider's own session length.